**Which tool deploys a Claude Enterprise MCP tunnel, and who does what**

The place where the tunnel stack will run decides the deployment tool for a Claude Enterprise MCP tunnel. A Linux host calls for Docker Compose. A Kubernetes cluster gives four choices: Helm, Argo CD, `kubectl apply`, and Kustomize. The engineer who handles the Kubernetes deployment works in bash or zsh. Work inside claude.ai, such as creating the tunnel and its tokens, belongs to a different role, the organization's Owner or Primary Owner.